In Claude Managed Agents (beta), a `limited` cloud sandbox blocks Claude API calls that create or update agents, sessions, environments or deployments. It also blocks calls that send session events and calls that run or unpause a deployment. No choice of key avoids the failure. A key from the session's organization gets 400, and a key from another organization gets either 400 or 403. These errors reach sandboxes in stages from December 14, 2026.